Engineering manager Nadia is scheduling next quarter for a desktop client that installs local Model Context Protocol (MCP) servers in one click without asking anything. She needs to know what to change, whether the change will break current behavior, and what to tell the support team.

SEP-1024, the MCP proposal created on 2025-07-22, answers all three. MCP clients must update their local server installation flows to comply with its security requirements, which center on showing the command and getting the user's consent first. Clients can implement this in new versions without breaking existing functionality, so Nadia can plan it for an upcoming release. Support should expect one visible difference: users will see consent dialogs where none existed before. Since SEP-1024 is preserved as a historical record, her team should build against the current MCP specification.